Halfway through a long answer about a refactoring, the text stops on Greg's Windows workstation at an insurance company, and he sees the words `Socket is closed`. He assumes he typed something wrong.

His prompt isn't the issue. In Claude Code, `Socket is closed` means the connection carrying a streaming response was closed while the response was still arriving. The most common cause fits his office: a corporate proxy on Windows dropping an established tunnel in the middle of a response.

What Claude Code does next depends on how far the response had progressed. It retries the request, keeps what Claude produced so far, or ends the turn. That handling dates from v2.1.214; earlier versions didn't retry and stopped the turn with this error, so Greg should run `claude update` if his install is older.